Claude Tag, Anthropic's product for tagging @Claude in Slack, has Microsoft Teams support listed as "Coming soon" on its product page. In the planned Teams version, users will tag @Claude, and it will read the conversation, understand the context and respond in real time. The version offered as available is the Slack one, for Claude Enterprise and Team customers.